# A Pairing Session on Missing Values

Two engineers are writing code that rebuilds leaves for the Access Transparency transparency log (beta). A leaf is the canonical, hashed form of an event served by the Activity Feed.

**Ines:** This `anthropic_access` event has no `resource_details`. Is the response broken?

**Tomas:** No, many access events come without it. It is a required field, so the leaf still has the key, and the value is plain `null`.

**Ines:** I was about to write `{"id":null,"parent":null,"type":null}`.

**Tomas:** That hashes differently. When `resource_details` or `actor` is omitted or served as `null`, the whole value becomes `null`. You build an object only when the event carries one, and then it has exactly its defined keys: `type`, `id`, and `parent` for `resource_details`, and `type` and `email_address` for `actor`. Both `parent` and `email_address` are always `null`.

**Ines:** So anything missing turns into `null`?

**Tomas:** Required fields do, whether they are absent or served as `null`. An optional field such as `user_profile_id` in version `0x02` works the other way. If it is absent or `null`, the key disappears from the leaf.

**Ines:** My helper maps empty strings to `null` on import.

**Tomas:** Remove that step. An empty string and `null` are different values in a leaf.

**Ines:** What about a missing fraction? Our database returns `2025-07-08T18:40:00.000000Z` for `created_at`.

**Tomas:** The feed served `2025-07-08T18:40:00Z`, and the leaf needs that exact text. `created_at` drops the fraction when microseconds are zero and has six digits otherwise. `accessed_at` takes 0, 3, 6, or 9 digits, whichever is shortest while preserving the nanoseconds. Both are RFC 3339 UTC and end in `Z`.